Every morning a property manager drafts tenant notices and summarizes maintenance reports in Claude, always with an Opus model selected. After he passes his Max plan's included limits, his prepaid balance drops faster than he would like.

That balance is his usage credits, the pay-as-you-go option on the Pro, Max, and Ultra plans, billed at standard API rates once an included limit is used up. The choice of model affects how far the balance goes. For most tasks, Anthropic recommends its most efficient Haiku model or the most recent Sonnet model, since these deliver excellent performance at lower token costs than Opus models. Moving his routine notices and summaries to one of those two models is a direct way to reduce what he pays in usage credits.